**Shipping a connector that syncs Claude Code usage into our BI tool. Beyond auth and version, any header worth adding?**

Add a `User-Agent`. Integrations built on the Claude Code Analytics API are encouraged to identify themselves this way, because it helps Anthropic understand usage patterns. The suggested format gives the app name, its version and a URL:

```text
User-Agent: YourApp/1.0.0 (https://example.com)
```

Swap in your connector's own name, version and address. The header only identifies the integration. Your requests to `/v1/organizations/usage_report/claude_code` still need Admin API credentials, for example an Admin API key in `x-api-key`, sent alongside `anthropic-version: 2026-10-21`.